A build engineer is cleaning up a forked project. Its status comments keep printing the previous owner's cloud identifier, and he wants the value assembled from his own settings instead.

In Anthropic's archived riv2025-long-horizon-coding-agent-demo, LEARNINGS.md traces this to hardcoded fallback strings for `AGENT_RUNTIME_ARN` in `bedrock_entrypoint.py`. That variable holds the ARN, or AWS resource identifier, of the AgentCore runtime. The recommended fix makes it a runtime environment variable constructed from `AGENT_RUNTIME_ID` and the AWS account ID. He defines it in the Makefile:

```makefile
AGENT_RUNTIME_ARN = arn:aws:bedrock-agentcore:$(CF_REGION):$(AWS_ACCOUNT_ID):runtime/$(AGENT_RUNTIME_ID)
```

Two steps follow. He adds the variable to the `launch` and `update-runtime-env` targets so that it reaches the runtime. Then he removes all hardcoded fallback strings, which appear in three places. The problem being fixed is the wrong Runtime ARN in the "Agent Session Started" GitHub comment, which LEARNINGS.md rates as cosmetic but confusing.